**We use Claude Desktop with Amazon Bedrock in the US, and after a December update new sessions suddenly open on Opus 5.6. Nobody picked that. Is it a bug?**

It was an intended change. Claude Desktop v19.39161.7 (December 21, 2026) made new Amazon Bedrock sessions in the US start on Opus 5.6 on third-party deployments, meaning those that use a provider such as Bedrock for the models. It applied where two conditions held together: people sign in with AWS, and the `inferenceModels` setting is unset.

If that describes your deployment, the update explains what you see. To decide the models yourself, have your administrator list them in `inferenceModels`. Once that list is set, the condition for the Opus 5.6 starting point no longer holds.